**Spelling out sandbox paths for Claude Code on Linux and WSL2**

Paths have to be written out, without wildcards, when an organization adds write denials to the Claude Code sandbox on Linux or WSL2. An entry holding a wildcard is skipped on those systems. This caution comes from the HIPAA settings example in the anthropics/claude-code repository and concerns the `denyWrite` entries of `sandbox.filesystem.denyWrite`.